**I'd love to turn an old myth into a narrated video with several scenes, and I don't want a presenter on camera. Does the Krea plugin for Claude have anything for that?**

The skill for that job is faceless-video, one of four skills in the Krea plugin in the Claude marketplace. It creates finished multi-scene, narrator-led faceless videos, and myth or fairy-tale retellings are among the formats its description names. The others are explainers, documentaries, educational stories, kids stories and narrated picture stories. One limit applies: the skill's description says not to use it for a single clip. A myth told by a narrator across several scenes fits faceless-video, while a request for one standalone clip falls outside it.